# Worked Example: Revising a Vague Prompt for Claude

Priya runs a small bakery and wants help from Claude, Anthropic's AI model. Her first draft of a prompt reads:

> Can you do something about the newsletter situation?

**Step 1: State the request simply and clearly.** The draft never says what Claude should produce. Priya replaces it with one plain sentence: "Write this month's email newsletter for my bakery."

**Step 2: Imagine a reader with no background knowledge.** Priya pretends that she is giving the instructions to someone who knows nothing about her business or her newsletter. That person would have to ask what the bakery sells, who subscribes, what is new this month, and how long the email should be. The exercise shows her which context she had been keeping in her head.

**Step 3: Add as much context as possible.** She answers every one of those questions inside the prompt, since a prompt for Claude should hold all the context that the writer can give.

Her revised prompt reads:

> Write this month's email newsletter for my bakery. We are a neighborhood shop that sells sourdough bread and seasonal pastries. Most subscribers are regulars who live nearby. This month we are adding a pear tart, opening on Sundays from 8 a.m. to noon, and closing on the 24th for oven repairs. Keep it under 200 words, with a friendly tone and no exclamation marks.

The ask in the final version is still a single clear sentence at the start. Everything after it is background that a newcomer to the bakery would have needed in order to do the job.